**Q: Claude's plan is 95% right. Can I just fix step three by hand instead of explaining the change in chat?**

Yes. In Claude Code's plan mode, press `Ctrl+G` and the proposed plan opens in your default text editor. You can change the text directly there before Claude proceeds, so rewriting one step doesn't require describing the change to Claude.

Plan mode is the permission mode in which Claude researches and proposes changes before starting the work, then presents a plan and asks how to proceed. If you would prefer that Claude make the revision itself, choose **No, keep planning** at that prompt and say what to change. Make your `Ctrl+G` edits before approving, since approval exits plan mode and Claude starts editing.